When a Claude Code session is created, updated or deleted on a self-hosted runner pool, the Compliance API activity (`ccr_session_created`, `ccr_session_updated` or `ccr_session_deleted` in `GET /v1/compliance/activities`) can name that pool with an ID like "ccpool_01HX...". A null does not prove that no such pool was involved. Besides sessions that were not on a self-hosted pool, null also covers an unknown pool and events that predate the field. The field is `runner_pool_id`.